A tech lead named Aiko has a large proposed code change waiting for approval. Her teammates find it hard to follow line by line, and she wishes they could see it laid out visually in the place where they usually discuss architecture.

The /miro-code-review skill in the Miro plugin for Claude Code turns any pull request (PR) into a visual code review on a Miro board. The review it builds contains a file-changes table, architecture diagrams and summary docs, and it is linked back from the PR, so someone who opens the pull request can find the board.

```
/miro-code-review
```

After connecting her Miro workspace, Aiko shares a board URL and describes the request in natural language. The plugin's listing suggests the wording "Review PR 123 on the board", where she would use the number of her own pull request.